The Solve Intelligence plugin for Claude, which supports patent workflows, names nine tools on its Claude marketplace listing. In the order shown there, they are:

- `search_patents`
- `get_patent_content`
- `search_npl`
- `lookup_patent_search_entities`
- `list_patent_law_and_standards`
- `read_patent_law_and_standard`
- `search_patent_law_and_standards`
- `grep_patent_law_and_standards`
- `get_patent_search_guidance`

The list opens with `search_patents` and closes with `get_patent_search_guidance`, and three of the nine names begin with `search_`.